**Why one mod button reads differently in two apps**

A button drawn by a Claude Code mod (a plugin whose `ui.render` hook returns a tree of elements) can show one piece of text in the Desktop app and another in the VS Code extension. The cause is which prop each app uses. VS Code puts the `label` prop on the button and leaves the children undrawn, while the Desktop app displays the children themselves. This split applies to any `Button` element given a `children` prop, and children that aren't a single string work only from Claude Code v2.1.295 onward.